**The life of a user event in Claude Managed Agents**

Claude Managed Agents, a beta feature of Claude Platform, runs an agent inside a session. A session is a running agent instance that performs a task within an environment, and an environment is the configuration that says where sessions run. The application and the agent communicate through events, which are messages such as user turns, tool results and status updates.

Sending a user event to a session sets five things in motion, in this order.

First, the service provisions a sandbox. The way that sandbox is built comes from the environment configuration that the session references.

Second, the agent loop runs. Claude reads the user's message and determines which tools the request calls for.

Third, those tools run. A file write, a bash command or another tool call of that kind executes inside the sandbox.

Fourth, events stream to the application. It gets real-time updates while the agent is working, so it can show progress as it happens.

Fifth, the agent goes idle. Once nothing is left for it to do, it emits an event whose type is `session.status_idle`.

Consider a user event that asks for a Python script that saves the first 20 Fibonacci numbers to `fibonacci.txt`. The sandbox is built from the environment. Claude chooses the `write` tool to create the script and the `bash` tool to run it and check the output file. The application sees `agent.tool_use` and `agent.message` events arrive along the way, and `session.status_idle` marks the end of the work.